**Telemetry is off, yet a memory dump can still leave the PC**

Olu administers Windows laptops for an engineering firm. He turned off telemetry in Claude Desktop on third-party (3P) and told his manager that a frozen or crashed app would now send nothing off the machine. A colleague asks whether he checked Windows itself.

The colleague has a point. When Claude Desktop stops responding or crashes, Windows Error Reporting, which is part of Windows, can make its own dump of the app's memory. That dump can hold conversation text or a credential. On a device where Windows sends optional diagnostic data, Windows can upload the dump to Microsoft, even with Claude Desktop's telemetry turned off.

Olu corrects his statement and plans a separate step. He will exclude `claude.exe` from Windows Error Reporting through the `ExcludedApplications` registry key on each laptop.